Starting a tenth or hundredth session in the Claude Managed Agents beta doesn't call for a new agent. The model, system prompt, tools, MCP servers and skills already live in a reusable resource that was created once and that carries a version. Keeping the setup there is easier to manage when sessions are numerous. What each new session needs is a reference to that resource: the agent's ID.